The message `Session <id> was stopped while the respawn was in flight` had an extra trigger in Claude Code before v2.1.246. In those versions, opening a background session right after dispatching it, while its process was still starting, could stop the session and show the message. From v2.1.246 on, opening a just-dispatched session at that moment waits for its process to start. The message now points to another Claude Code process stopping the session during a restart.